An events agency is adding Claude to its planning portal in two stages. At launch, Claude only has to call the actions of a hosted venue-booking service that speaks Model Context Protocol (MCP) at a public address. Later, planners want it to use brief templates and floor plan files from an MCP server running on their own laptops.

The stages call for different features. For launch, the Claude API's `mcp_servers` parameter fits: it lets Claude connect directly to remote MCP servers, and it is meant for servers that are accessible by URL when tool support is all that is required.

The second stage points to the MCP helpers in the Anthropic TypeScript SDK, found at the beta path `@anthropic-ai/sdk/helpers/beta/mcp`. These functions convert MCP types to Claude API types. Any one of four needs favors them: a local server, MCP prompts, MCP resources, or more control over the MCP connection.